A veteran estimator is handed a tidy summary of a customer's drawing package and stops at one quantity, asking where that number came from. The customer-inquiry-intake skill in Anthropic's Claude for Manufacturing plugin is designed so that he always has an answer.

Every field the skill extracts from a request for quotation (RFQ) carries its provenance, meaning which file and which page it came from. The estimator can then verify a value without re-reading the package. This information is not optional: `field_sources` is a required field, and the consumer of the extraction blocks on it. The skill's stated reasoning is that an estimator who cannot trace a number will re-derive all of them, and the extraction has then saved nobody anything. It says provenance separates a useful extraction from one that must be checked from scratch.